**Does the agent's final answer come inside the workflow run's events, or afterward? A concrete walkthrough would help.**

It comes afterward. Suppose a Claude Managed Agents (beta) agent is asked which of 300 contracts have a change-of-control clause, and it starts a workflow run, a server-executed program that coordinates many agents.

1. `workflow_run.created` names the run "Find change-of-control clauses" and lists the phases "Read the contracts" and "Reconcile the findings". `workflow_run.status_running` follows.
2. As work proceeds, phase events mark each phase, and every new thread sends `session.thread_created` with the run's `workflow_run_id`.
3. `workflow_run.status_ended` arrives with `result: {"type": "completed"}`.
4. The agent replies, "41 of the 300 contracts have one," and `session.status_idle` arrives with `end_turn`.